**Market sizing in the sector-overview skill: which numbers does it ask for?**

Four items make up the market size and growth part of the sector-overview skill, which ships in the market-researcher plugin of Anthropic's anthropics/financial-services repository. The first is the total addressable market (TAM), which must come with a source. The second is historical growth, stated as a 5-year compound annual growth rate (CAGR). The third is a forecast growth rate together with its key assumptions. The last is market segmentation by product, geography, end market and customer type. These items open the market overview, the second step of the skill's workflow.